**One HTTP `402`, two possible stories**

A non-streamed Claude API call billed to a customer hides whether it failed before Claude replied or partway through, so give the customer both pieces of advice. For an early failure, where Anthropic can't bill the organization (a suspension is one example, and the response stays silent on why): review the Claude account and billing status. For a mid-reply failure, usually spent credit but sometimes a suspension: buy credits or check the account. Having no credit at arrival is different and returns `linked_organization_spend_limit_reached`. Claude Platform linked billing (beta) labels the two-story case `linked_organization_billing_unavailable`.